Whether an HTTP object crosses into the SDK decides which code the 1.x upgrade of the `anthropic` Python SDK touches. Consider a project that calls a weather service with `httpx` in one file and builds `httpx` objects for the Claude API client in another. The weather file is left alone. The second file may need edits, because `anthropic` 1.x runs on `httpx2`, a maintained fork with the same classes and behavior, where 0.x ran on `httpx`. Both files are found the same way, by searching for these import forms:

```
import httpx
from httpx
```